A genealogy research agent queries a historical-records archive over an ordinary web API that wants a key. The archive offers no MCP server, so the developer concludes that the platform's secret storage is irrelevant here and plans to write the key into the agent's instructions.

Vaults in Claude Managed Agents (beta) hold more than MCP logins. A vault, which stores credentials that Anthropic manages for the developer, also takes credentials of the `environment_variable` kind. Such a credential is substituted into outbound requests at egress, meaning at the point where the request leaves.

For the records archive, the developer creates an `environment_variable` credential with `POST /v1/vaults/{vault_id}/credentials` and attaches the vault to the session through `vault_ids`. The key then lives in the vault instead of the instructions. The create call needs `anthropic-beta: managed-agents-2026-04-01` when made without an SDK.